"How do I sum up what my release helper can do in a few lines?" asks a technical writer documenting her team's Claude Code plugin. She finds a pattern in the sample `enterprise-devops` plugin, the advanced example in the plugin-structure skill of Anthropic's plugin-dev plugin. Its example deployment-orchestrator agent has a `capabilities` list in its YAML frontmatter, the metadata at the top of the file. The list has five items, each a short phrase that begins with a verb:

```yaml
capabilities:
  - Plan and execute multi-stage deployments
  - Coordinate service dependencies
  - Monitor deployment health
  - Execute automated rollbacks
  - Manage deployment approvals
```

Together they cover planning and running staged deployments, handling how services depend on each other, watching health, rolling back automatically and managing approvals. She can write her own list in the same form.